Ads by Markifact is a plugin for Claude that appears in the Claude marketplace and is made by Markifact. It brings advertising platforms into Claude, with the marketplace listing naming five of them directly: Google Ads, Meta Ads, TikTok Ads, LinkedIn Ads and Microsoft Ads. The listing puts the overall reach at "50+ platforms".